A QA engineer edits her project's Claude Code settings mid-session and nothing happens, with no error or explanation. A colleague had set up a guard that rejects such edits and is supposed to print "ask the lead first."

That guard is a `ConfigChange` hook, which can block the reload after a configuration file changes, and its blocks are silent. Neither the user nor Claude sees a message. In JSON output, `reason` is accepted but never shown, and stderr from an exit with code 2 isn't shown either. Adding `systemMessage` or `continue` doesn't help, because Claude Code discards both from this hook's JSON output and acts only on the blocking decision.

The one trace Claude Code leaves is a line in the debug log, which is where she can confirm the block. Her colleague has to announce the rule some other way.